**Giving phone numbers to a common area and taking them away**

To attach phone numbers to a Zoom Phone common area, an integration uses the granular OAuth scope `phone:write:common_area_number:admin` or `phone:write:common_area_number:master`. Detaching numbers is treated as a delete action, so it uses `phone:delete:common_area_number:admin` or `phone:delete:common_area_number:master`. That is how the partner-built Zoom plugin in the anthropics/knowledge-work-plugins repository records the two endpoints in its OAuth reference file, `granular-scopes.md`.